**Asking for the plan**

Devon, a freelance developer, has just added a planning plugin to Claude Code and is looking at an empty prompt. He knows what his client wants built but not what to type to get a plan for it.

The plugin is html-plan, from the anthropics/claude-plugins-community repository, and it starts with a slash command, meaning a typed command that begins with `/`. Devon writes `/html-plan` and follows it with a description of the task. The plugin's README gives this example:

```
/html-plan add send later to the composer
```

Everything after the command, here "add send later to the composer", says what the plan should cover, so Devon puts his client's feature in that position. The output is one HTML page containing the plan. That repository is deprecated and points users to claude.ai/plugins for installing plugins.